A university library's catalog system is a Java application built with Maven. Its developer wants Claude to suggest subject headings for new books, calling it through the university's Azure account, and is editing `pom.xml`.

Claude in Microsoft Foundry takes two artifacts from Anthropic's Java SDK: the main library and the Foundry one. This example uses version 3.27.0 for both:

```xml
<dependency>
    <groupId>com.anthropic</groupId>
    <artifactId>anthropic-java</artifactId>
    <version>3.27.0</version>
</dependency>
<dependency>
    <groupId>com.anthropic</groupId>
    <artifactId>anthropic-java-foundry</artifactId>
    <version>3.27.0</version>
</dependency>
```

A Gradle build declares the same pair as `com.anthropic:anthropic-java:3.27.0` and `com.anthropic:anthropic-java-foundry:3.27.0`. Should the catalog authenticate with Microsoft Entra ID, the developer adds a third dependency, the Azure Identity library `com.azure:azure-identity`, at the latest version listed on Maven Central.